A graduate student named Tobias wants a paid Claude plan before thesis season. He has Claude for Android open on his phone and keeps looking around the chat screen for somewhere to subscribe, without knowing where to begin.

Signing up for the Claude Pro plan on Claude for Android starts in Settings, and getting there takes three moves. Tobias opens the app, opens the side menu, and taps the gear at the bottom of that menu. The gear may be shown as his initials or his photo, and he taps whichever one is there.

Once in Settings, he taps "Upgrade" on the "Want more Claude?" card, then "Pro," selects monthly or annual billing and taps "Get Pro plan." Should Settings show a "Claude Pro" card instead, he taps its button that starts with "Get Pro plan." Either route ends with the payment instructions for the in-app purchase.